`self` entries on a Claude Managed Agents multiagent roster (beta) represent the coordinator agent itself and show up under the coordinator's own `name`. In the Python SDK example below, where `reviewer` is an agent created earlier, the entry is listed as "Research lead". Names have to be unique across the whole roster, so `reviewer` needs a different one, and no agent should be given the name `self`.

```python
lead = client.beta.agents.create(
    name="Research lead",
    model="claude-opus-5-6",
    system="Spawn a copy of yourself for each independent topic. Start a workflow run for large document sets.",
    multiagent={
        "type": "multiagent_20261001",
        "subagents": {"type": "enabled",
                      "predefined_agents": [reviewer.id, {"type": "self"}]},
        "workflows": {"type": "enabled"},
    },
)
```